**Our app has lots of forms and attachments. Does the browser toolset have anything beyond clicking around, like keyboard input, uploads or JavaScript?**

Yes. The browser toolset in the Claude Messages API, declared as one `tools` entry with type `browser_toolset_20260801`, includes the keyboard members `type`, `key` and `hold_key`, plus `form_input`, `file_upload`, `javascript_exec` and `wait`.

Every one of them can be configured separately under its own name in the entry's `configs` object, for example `configs.file_upload` or `configs.javascript_exec`. Don't assume that all of them are switched on just because they belong to the family. The default for whether a browser member is offered to the model is set per member, and that default applies wherever the member's key is absent from `configs`.